**Q: I assume the audit log example in plugin-dev's hook docs records only the tool name and time, in a file inside the project folder. Correct?**

Both parts are off. The audit logging example in the advanced reference of the hook-development skill (plugin-dev plugin, `anthropics/claude-plugins-official`) appends to `~/.claude/audit.log`, under the home directory. Each line has four fields separated by pipes: a timestamp from `date -Iseconds`, the value of `$USER`, the tool name taken from `.tool_name`, and the full hook input. The script doesn't deny anything and ends with exit 0.

```bash
#!/bin/bash
input=$(cat)
tool_name=$(echo "$input" | jq -r '.tool_name')
timestamp=$(date -Iseconds)

# Append to audit log
echo "$timestamp | $USER | $tool_name | $input" >> ~/.claude/audit.log

exit 0
```